**Q: I added a deny rule, `WebSearch(competitor pricing)`, to my Claude Code permissions so it won't search for that phrase. Now I get a warning at startup. What's wrong with my rule?**

Permission checks in Claude Code don't match deny or ask rules written as `WebSearch(some words)`, so your rule isn't blocking those searches. Claude Code 2.1.359 (January 5, 2027) added the startup warning to point this out.

The form that works is the plain rule with nothing in parentheses:

```
WebSearch
```

It covers every search, not only a chosen phrase. As a deny rule it refuses all web searches, and as an ask rule it has Claude Code ask you about all of them. Replace the rule that has words in parentheses with the plain one.